Six research tasks were set aside before Anthropic computed its main averages from the November 3, 2026 runs: a computer security research survey, four biology tasks, and one task where a Claude Sonnet 5.5 attempt was halted by a safety check that Anthropic adds to its own evaluations. Removing them from the 50-task subset leaves 44 tasks, the ones answered by all settings and completely graded by the judge. A mean over those 44 is what a headline DeepResearch Bench II score from Anthropic refers to.